# Briefing for administrators: gateways and managed settings in Claude Code 2.1.327

**Audience:** people who run a gateway for Claude Code, Anthropic's terminal coding tool, or who distribute managed settings to its users.

**A new gateway hint header.** Claude Code 2.1.327 added `x-claude-code-managed-settings-checksum` to its gateway hint headers. The header is sent where managed settings set this variable:

```
CLAUDE_CODE_GATEWAY_HINT_HEADERS=1
```

The condition includes deployments whose managed settings already had the variable set. An organization that enabled hint headers before this release therefore gets the new header with no further change on its side.

**Billing groups for sessions.** The release added support for naming a session's billing group with a setting called `attributionProject`. It applies to Claude apps gateways that set `admin.billing_group_tag`. Two names are involved: `attributionProject` names the group for the session, and `admin.billing_group_tag` is what the gateway sets.

**Diagnostics to point users at.** When a user reports that some configuration has no effect, two commands now show more than they did:

- `/status` carries a list of problems. It covers ignored permission settings, an unavailable sandbox, hook matchers that never match, keybinding errors, and broken files for agents, skills, commands and output styles.
- `/config` adds a note to a row when other settings override it.